**Giving a name to content that never touched the disk**

A meeting transcript held in a Ruby variable has text but no file name. To store it in the Claude Files API, pass the text as the first argument of `Anthropic::FilePart.new`, set the MIME type with `content_type:`, and supply the missing name through `filename:`. The Anthropic Ruby SDK treats the string as the file's contents. The Files API is out of beta, and this call works header-free on SDK 1.64.0 or later.

```ruby
transcript = "Ana: Let's move the demo.\nBen: Agreed."

client.files.upload(
  file: Anthropic::FilePart.new(transcript, filename: "transcript.txt", content_type: "text/plain")
)
```